A Claude Tag request, the message that hands Claude a task in a workspace channel, should lead with the goal and follow with the process that matters. It says what the requester is trying to accomplish and why, what a good result looks like, and where that result will go. It then adds only the steps or constraints that the requester cares about. For everything else, knowing the intent lets Claude make good calls on details that were never spelled out.